**Empty thinking blocks sandwiched between tool calls: what are they?**

*Reading raw transcripts from my research agent on the Claude API. Between calls I find blank thinking blocks, and the UI shows nothing for that stretch. Related?*

They can be. Some Claude models write progress updates, which are notes between tool calls. On those models the notes come back as thinking blocks, and the blocks are empty by default. An interface that renders only `text` blocks therefore makes the agent look silent while it works.

The fix is to show progress updates in your application. This applies only to the models that write them. Leave the blank blocks in the conversation history as well: an empty thinking block with a signature is valid, and you send it back like any other block.